An e-commerce consultant named Priya is advising a kitchenware brand that sells on Amazon. The client asks her which kinds of work Claude could help with once their seller account is connected, and she wants to answer with a list of names.

The Claude marketplace listing for Amazon Selling Partner, a beta plugin that connects an Amazon Seller Central account to Claude, shows six skills under "What's included":

- `fba-inbound-management`, for sending inventory to Amazon's fulfillment network
- `finance-month-end-closer`, for closing and reconciling a completed month
- `invite-secondary-users`, for inviting an account's secondary users to the plugin
- `listing-buyability`, for diagnosing why a listing can't be bought
- `listing-compliance`, a compliance gate that runs before a listing write
- `listing-issues`, for fixing issues reported on a listing

Priya can tell her client that three of the six skills deal with listings, while the others cover inbound inventory, monthly finances and user invitations.